A grant-finding service for nonprofits has a run that stalled because one of its web lookup settings stopped being valid. The developer's plan is to throw the run away and start again from the same agent definition, which still contains the bad setting.

Claude Managed Agents lets the stalled session be repaired. When a session first initializes `web_search` or `web_fetch` and finds a previously accepted setting invalid, it emits `session.error` and goes `idle` without retrying. Recovery takes three steps:

1. Fix the setting with a session tools update, which is a session update that supplies `tools`. This repairs the stalled session.
2. Update the agent too, so new sessions get the fix.
3. Send a new `user.message`, because the session does not retry on its own.

The corrected `tools` go through the same domain list validation, so a malformed entry returns a 400 `invalid_request_error`.